Kenji added his studio's plugin catalog to Claude Code from his own fork of the repository. Later he declared a catalog with the same name in his user settings, pointing at the original repository. Now its plugins don't load, and `claude plugin list` says it `is added but ignored`, with this reason:

```text
Its source doesn't match its extraKnownMarketplaces entry in user or managed settings
```

The catalog is a marketplace, and `extraKnownMarketplaces` is the setting that declares marketplaces. Claude Code ignores a registered entry that differs from the declaration of the same name.

Kenji can resolve the disagreement from either side. He can re-add the marketplace from the declared source, or change the declaration. Adding the fork again while the declaration stays as it is won't work, because `claude plugin marketplace add` refuses the same mismatch with a `Cannot add marketplace` error.